**Q: We run tools on our side for a Claude Managed Agents session. After a reconnect we replay the event history through our handler, and I'm worried about running the same tool call twice. Which calls should we act on?**

Sort the calls in the history from `events.list()` into three groups. Don't start a call that already has a result. Don't start one that your own record shows you started, even when no result appears yet. Answer all the others. The middle group depends on your bookkeeping, so keep a record of each call when you start it and consult that record during replay. Sessions that use async tools have additional reconnection guidance of their own.